**Clean logs, no warnings. Does that prove my profile was used?** I run the Anthropic Terraform provider against the Claude API and want to confirm the credential from the output.

Silence proves nothing here. When `ANTHROPIC_API_KEY` or `ANTHROPIC_AUTH_TOKEN` is set, it wins over a profile and the provider prints no warning. Remove the variable from the job or shell that exports it. The one thing that stops the override is a `profile` argument in the provider block:

```hcl
provider "anthropic" {
  alias           = "admin"
  organization_id = var.organization_id
  profile         = "admin"
}
```

A block with `profile` always uses that profile and ignores every other credential in the environment. This sample is an aliased block for an organization-level profile, so it applies to the resources that name `anthropic.admin` in their `provider` line.